The pipeline scanner skill keeps Salesforce current for Anthropic's business development team. It reads internal guidance on opportunity stages and checks it against what is actually happening in Gmail and Gong. John Albert's August 7, 2026 article explains that the skill has Claude propose each Salesforce update with the evidence behind it and wait for the rep's approval. When a rep edits or rejects a proposal, the reason is recorded so that the mistake isn't repeated.